The `ai-governance-legal` plugin, from Anthropic's claude-for-legal GitHub repository, is meant for four roles, each with its primary workflows. Privacy counsel or AI governance counsel use it for impact assessments, vendor AI review and regulatory gap analysis. Product counsel use it for use case triage and for launch review where a launch has an AI component. A general counsel (GC) or legal ops team uses it for AI policy governance, escalation and board-level issues. Procurement or legal staff use it for vendor AI contract review.